A data platform lead is writing an internal note on what her team gets from connecting Claude Code to their Atlan catalog. She read that there are 15 tools, yet a colleague counts only 12 after installation, and she wants to know which number belongs in the note.

Both numbers are correct. The Atlan plugin for Claude Code provides 15 MCP tools, meaning functions that Claude Code can call through the Atlan MCP server to discover, explore, govern and manage data assets. Of these, 12 are enabled by default. The remaining 3 are available only via feature flags, which are switches set for the tenant, so a default setup shows 12. Her note can say: 15 tools in total, 12 on by default, and 3 dependent on flags.